# Enabling every iOS service across all simulators

Claude Code Desktop can leave unused iOS services like iCloud and push notifications off in the iPhone and iPad simulators it boots (Claude Desktop v19.28495.0 or later, with the iOS Simulator pane in public beta on macOS). To have every service on in all simulators rather than in a single one, change an app-level setting. Open **Settings > Code** or **Settings > Claude Code**, depending on which appears in the desktop app, and switch off the toggle named **Save simulator memory**.